**How to run a first trial of Claude Opus 5.5 on your own work**

These steps follow the approach that Anthropic suggested on November 12, 2026.

1. **Choose the task.** Pick something you would normally split across several requests. Anthropic's examples are a research memo, a variance analysis, and a deck built from an existing doc.

2. **Supply the material.** Give Opus 5.5 the files it needs. Anthropic also counts connectors, which let Claude reach your work files and systems, among the most useful steps for output that fits your work, because Claude can then fetch what the task requires and is not confined to pasted text. If you are a member of a Team or Enterprise plan, an owner has to turn the connector on first.

3. **Write one message.** Describe your goal, the finished output, and the points at which you want Claude to stop and ask. Avoid issuing the instructions one by one. According to Anthropic, Opus 5.5 is better than Opus 5 was at taking long, multipart work to the end.

4. **Leave effort at Medium.** Effort is the setting that controls how long the model thinks, and Medium is the default for Opus 5.5. To change it, click the model name next to the send button and choose Effort.

5. **Compare.** Set the result beside what you are used to getting from other models.